After hand-editing the JSON file that lists his agency's Claude Code plugins, Andre pastes it into a generic JSON checker to catch stray commas. The checker says the syntax is fine, but it knows nothing about which fields Claude Code expects.

Claude Code has its own check for a plugin marketplace, the directory whose `.claude-plugin/marketplace.json` file lists plugins and where to fetch them. Andre runs `claude plugin validate` on the marketplace directory:

```bash
claude plugin validate ./my-marketplace
```

The command checks three things in that file: the JSON syntax, the required fields, and each plugin entry. For a valid file, the last line of the output reads `✔ Validation passed`. One gap remains: an entry whose `source` path points to a directory that doesn't exist still passes, and the problem surfaces only when `claude plugin install` fails.